Aisha is writing a small audit log for her startup's provisioning tool. After each automated identity is placed in a workspace, she wants to record what came back, and she needs the field names before she defines her log table.

The Claude API's Create Service Account Workspace Member endpoint, `POST /v1/organizations/workspaces/{workspace_id}/service_accounts`, returns a `ServiceAccountWorkspaceMember` object. An example 200 response looks like this:

```json
{
  "created_by_actor_id": "created_by_actor_id",
  "implicit": true,
  "service_account_id": "service_account_id",
  "type": "service_account_workspace_member",
  "workspace_id": "workspace_id",
  "workspace_role": "workspace_admin"
}
```

`implicit` is a boolean in this example, and `type` holds the value `"service_account_workspace_member"`. Aisha can store `service_account_id`, `workspace_id` and `workspace_role` as the core of each log row. Her tool calls the endpoint with an `org:admin` OAuth access token, since Admin API keys are not accepted.